After each summary, a car-troubleshooting app on `claude-opus-5-6` helpfully inserts a note, "Earlier symptoms are recapped above," and also re-sends the driver's first message for context. The next request then trips over Claude's recent reasoning.

Both habits break a condition of compaction with preserved thinking on the Claude API (beta, header `compact-2026-09-04`). Kept turns are the turns placed after the compaction block, and their thinking blocks are checked against the conversation that produced them. For that thinking to stay valid:

- The kept turns directly follow the summarized messages.
- Each kept message is sent exactly as it is in the app's history.
- Summarized messages are not sent again.
- No message is skipped or added between the last summarized message and the first kept one.

The developer removes the note and the repeated message, so the block is followed immediately by the untouched turns.